Every unit test passes on Daniel's laptop, but he notices that he never started a Redis server, so nothing has touched a real database yet. That is expected: for the reference Redis session-store adapter in the Claude Agent SDK for TypeScript, which saves transcripts through `ioredis`, `npm test` runs against an in-process mock. Checking against a real backend is the job of the live conformance tests, which are gated on the environment variable `SESSION_STORE_REDIS_URL`. He starts Redis in Docker, installs dependencies in the adapter's directory and runs the `test:live` script:

```bash
docker run -d -p 6379:6379 redis:7-alpine
cd examples/session-stores/redis
npm install
SESSION_STORE_REDIS_URL=redis://localhost:6379/0 npm run test:live
```

The repository's CI doesn't build or test these reference adapters, and they aren't maintained as production code. The conformance suite proves correctness, while resilience under load needs separate testing.